**Q: New to UX writing here. When Claude has to come up with text for a design, where is it supposed to start under the frontend-design skill?**

It starts with two questions, asked before any copy is written. The frontend-design skill in Anthropic's claude-plugins-official repository tells Claude to ask what the design needs to say, and then how that can best be said to help the person navigate the experience.

The first question settles the content of the message. The second settles its wording, and the measure is whether the person using the interface can find their way. This step comes up regularly, since the skill notes that a design brief often may not contain real content, which leaves Claude to produce the copy and placeholder content itself.